**Counting passes toward three**

The pass count in a measured latency search for a Claude API workload must reach three full passes for each chosen result and for the baseline, the current setup. A full pass covers the whole eval, less any tasks set aside. The final re-run is one of the three. A pass run to remove kept changes also counts, for every configuration that ran in it. A result that ends below three is labeled provisional, while other configurations may remain at a single pass with the label indicative.